**Q: I've sat through plenty of contract review cycles. Is it true that Newfront's tool gets them done in minutes?**

That is the result Anthropic's Newfront case study reports: contract reviews are completed in minutes instead of days. The tool in question is Newfront's contract review tool, which is powered by Claude and is aimed at CFOs and legal teams. It provides insights on two things, coverage gaps and suggested adjustments. According to the case study, the tool turns days of back-and-forth emails into instant insights, and legal teams have eliminated the need for time-consuming calls and email chains.